A yes-or-no checkbox is how a drone-mapping startup's tracker stores reviewer verdicts on Claude security items. It cannot tell a gap that the company chose to live with from one simply marked as missing.

The Security posture page in claude.ai records these verdicts as attestations, a person's statement of how the organization stands on a control (one recommended setting or practice). An attestation has one of three values, which a Python mapping can mirror:

```python
ATTESTATION_MEANING = {
    "completed": "in place",
    "accepted_risk": "not in place, risk accepted",
    "control_failed": "not in place",
}
```

Only `completed` says that the control is in place. Both `accepted_risk` and `control_failed` say that it is not, and they differ in whether the organization accepts the risk. Replacing the checkbox with this three-way field lets the tracker store attestations read through the Compliance API without losing that difference.